# Handover memo: the overnight refactoring agent (Claude Managed Agents, PHP)

You are inheriting a job that tidies our code each night on Claude Managed Agents. The agent, a reusable and versioned configuration, was created once during setup with the beta call below. It uses PHP SDK 1.0.0 or later, since earlier versions require a `type:` argument on most `::with()` calls. The `BetaManagedAgents...` classes are imported from `Anthropic\Beta\Agents`.

```php
$agent = $client->beta->agents->create(
    name: 'Coding Assistant',
    model: 'claude-opus-5-6',
    system: 'You are a helpful coding assistant.',
    tools: [
        BetaManagedAgentsAgentToolset20260401Params::with(
            defaultConfig: BetaManagedAgentsAgentToolsetDefaultConfigParams::with(
                permissionPolicy: BetaManagedAgentsAutoPolicy::with(),
            ),
            configs: [
                BetaManagedAgentsWebFetchToolConfigParams::with(enabled: false),
                BetaManagedAgentsWebSearchToolConfigParams::with(enabled: false),
            ],
        ),
    ],
);
```

The four named arguments give the agent's name, model, system prompt and tools. The `tools:` array holds one toolset entry, and two settings inside it matter to you.

**Approvals.** `defaultConfig:` sets the `auto` permission policy. Under it a tool call can stop and wait for approval, and our code that streams the session's events has to respond. A paused call appears as an `agent.tool_use` or `agent.mcp_tool_use` event whose `evaluatedPermission` is `'ask'`. Nobody watches this job at night, so the loop replies `deny`. If someone asks you to reply `allow` across the board to get more done overnight, decline: allowing every paused call is never the right answer.

**Web access.** Both `web_fetch` and `web_search` are off because refactoring our repository does not need the web. Should the job description change so that it does, set `enabled: true` on the entry for the tool in question. Making the job broader or more open-ended is no reason to turn them on.